Installing the `mcp` Python package happens at container start, just before the sample server launches, in the quickstart for MCP tunnels on Claude Platform (research preview). A single shell command does both jobs:

```yaml
    command: sh -c "pip install --quiet mcp && python hello_server.py"
```

The bare filename `hello_server.py` resolves because the working directory is `/app` and the mount `./hello_server.py:/app/hello_server.py:ro` puts the script there, read-only. The container runs on `python:3.13-slim`. In the Compose file, this sample MCP server that Claude reaches through the tunnel is the service `hello-mcp`.